The financial risk assessment example in Anthropic's "Building Effective AI Agents" guide is a hypothetical multi-agent parallel workflow for evaluating loan applications and investment proposals. A data aggregation agent first collects the relevant information. Four agents then analyze it simultaneously with their own tools: a credit risk agent, a market risk agent, an operational risk agent and a regulatory compliance agent. A risk aggregation and decision engine consolidates their assessments and weights them according to institutional policies. Decision makers receive risk scores, approval/denial recommendations and detailed analysis reports.